**The MCP Registry REST API**

The MCP Registry REST API is read-only and unauthenticated, and its base URL is `https://registry.modelcontextprotocol.io`. Aggregators, the downstream services that consume the registry and add value to it, use this API to populate their data stores. They are expected to scrape on a regular but infrequent schedule, such as once per hour, and to persist what they fetch in their own data store. The MCP Registry, currently in preview, does not provide uptime or data durability guarantees.